No recovery window exists after a successful Compliance API delete, so a Claude Enterprise team retiring a project in claude.ai's new projects experience, where Claude coordinates work in one ongoing conversation, saves content first. The places to export from are the project's sessions, the project's attachments, and the chats of whoever owns the project. Certain older sessions may never show up in the session list yet still be removed. With the export finished, the team calls Delete project and then confirms the result, which completes the sequence of export, delete, confirm.